An operations engineer, Sofia, wants traces from the Claude for Office add-in to land in the monitoring collector her team already runs. She isn't sure whether to give the full path or how to pass her collector's token.

The bootstrap response, the per-user JSON that an admin-hosted endpoint returns, has two keys for this:

```json
"otlp_endpoint": "https://otel-collector.your-domain.com",
"otlp_headers": "Authorization=Bearer <collector-token>"
```

`otlp_endpoint` is the base HTTPS URL of an OpenTelemetry collector that you operate. Sofia leaves the path off, since the add-in appends `/v1/traces` itself and posts OTLP/HTTP. `otlp_headers` takes the standard `key1=value1,key2=value2` format.

The add-in runs in a browser, so the collector must allow CORS from the add-in origin, `https://pivot.claude.ai`. The `claude-for-msft-365-install` bootstrap command notes that most collectors default to same-origin only and points to `cors.allowed_origins` on the OTLP/HTTP receiver.